**Q: I'm new to the Claude Console and can't find where to put our own encryption key. I opened Data retention, but there's nothing about keys on it. Am I on the wrong page?**

You're on the right page. Claude Platform manages customer-managed encryption keys (CMEK) in a section called **Encryption keys** on the Data retention page of the Claude Console. The direct address is:

```text
https://platform.claude.com/data-controls/retention#encryption-keys
```

When that section doesn't show, open the dropdown menu at the top of the page and pick **Organization**. Two prerequisites are also worth checking: CMEK has to be turned on for your organization, and you need to be an Organization Admin on Claude Platform. From **Encryption keys** you can add an AWS KMS key and verify it.